# Data access in the Clinical Trial Forecast skill

Clinical Trial Forecast is a skill in Anthropic's anthropics/life-sciences GitHub repository that estimates the probability that a registered clinical trial meets its goal. Separate sub-agents carry out its steps, and the file reference/sources.md sets out what each step may draw on. The person who launches a run decides what it may use. Two kinds of material exist, and a run may have either one or both.

The first kind is the run's own files, which are attached to the task or packed into the skill's data/ folder. Registry records are kept under raw/ctgov/. Documents such as papers, protocols and regulatory documents are kept under sources/docs/, and sources/INDEX.tsv lists them. Every step may read these files, and a run on files only uses nothing else.

The second kind is outside tools. A sub-agent finds them quoted in its brief as "Data access the person allowed". They may be a registry or literature connector belonging to the person's organization, or the task's web search and web fetch, and they apply only where the person said their organization permits them for this work. The skill instructs sub-agents to use exactly those tools and no other, even when more are available to them.

Outside tools bring a rule about what leaves the run. A search query is text sent outside, so the skill tells sub-agents in every step never to put anything from the person's background, held in intake/, into a query or a fetched URL. The forecast trial and its drug are public and may be named freely. The exception arises when `asset.public` in project.json is false, and the sub-agent then follows the confidentiality rule stated in its prompt.